**Truncated output with no exception in PHP**

A PHP service might save half an answer from a Claude API stream while its logs show no failure. That outcome fits a server closing the connection partway through, which the PHP SDK reports as a normal end of stream. The SDK's `APIException` and `APIConnectionException` don't cover mid-stream drops. Some drops throw from the HTTP client, for instance `\RuntimeException` when Guzzle 7 meets a connection reset, and a server-side close throws nothing. Before treating the output as finished, check that the stream delivered a `message_stop` event.